**Q: I start a fresh shell for each command from Claude's bash tool because I figured Anthropic remembers the directory between calls. Why does `cd` keep getting forgotten?**

Session state for the Claude API bash tool is client-side, and maintaining it between turns is your application's job. Keep one bash process alive and run every command inside it, so that environment variables and the working directory carry forward. Take this Python list of commands, sent to a single session in order:

```python
commands = [
    "cd /tmp",
    "echo 'Hello' > test.txt",
    "cat test.txt",  # The session is still in /tmp
]
```

The final `cat test.txt` runs in `/tmp`, where the previous command wrote the file, because the same process handled the `cd`.